`ZOOM_SDK_KEY` and `ZOOM_SDK_SECRET` are the two credential variables in the Android Meeting SDK reference of the Zoom plugin, a partner-built Claude plugin in Anthropic's knowledge-work-plugins repository. The key is the SDK signing identity, and the secret is the server-side signing secret. The reference marks both as required and gives the same location for each:

```
Zoom Marketplace -> Meeting SDK app -> App Credentials
```